**`page` and `next_page` in List Session Threads**

`page` is the optional string query parameter that paginates List Session Threads (`GET /v1/sessions/{session_id}/threads`), a beta Managed Agents endpoint of the Claude API. It takes an opaque cursor copied from the `next_page` field of a previous response. The cursor is forward-only. A null `next_page` means that no more results remain.

```
GET /v1/sessions/{session_id}/threads?page=page_MjAyNS0wNS0xNFQwMDowMDowMFo=
```